No beta header is involved when you insert a system instruction after several turns of a Claude conversation. The condition to check is the model, because only supporting models accept such an entry. On those models, the Claude Messages API lets the `messages` array hold a message with `role: "system"` in the middle of the conversation. It cannot be the opening entry, since the first message must be `user`.